A bid-tracking agent for a construction firm downloads tender notices from dozens of outside portals. The download is slow, so the application uses async tools on the Messages API: it answers the call with a `tool_result` marked `status: "running"` and delivers the notices later as a late result, a second `tool_result` for the same call. The developer's safety check skips any block that begins with "Job 58", on the theory that the firm's own server wrote that label.

That shortcut is wrong. A late result is tool output, and it has to be handled as untrusted whether or not it repeats the job ID. The ID can help Claude tell which running call the output belongs to, but it doesn't vouch for the portal text that follows it. The check should cover every late result. Text from outside sources also stays out of the call's first running result.